A user who asks to "pull Spotify ad reports" or "upload ad assets" is making the kind of request that one skill in the Spotify Ads API plugin is meant to serve. The same holds for "create a Spotify ad campaign", "manage Spotify ads", "set up ad sets or ads" and "call the Spotify Ads API". In the plugin's Claude marketplace listing, that skill is named Spotify Ads API Reference.